A skill uploaded to Claude for M365 belongs to the device profile rather than to the person who uploaded it. The same is true of templates bundled with that skill and of skills that Claude drafted and the user saved locally. People who share one operating system account and reach the same browser store therefore share all of them. The add-in stores these skills in an IndexedDB database named `claude-local-skills`.